**Lecture notes: how far an edit reaches in a Claude conversation**

On Claude models with preserved thinking, such as Claude Sonnet 5.6, a request that carries earlier thinking blocks back to the Claude API goes through a prefix check. A block's prefix consists of everything ahead of it: `system`, `tools`, and each prior message. The check compares that material because it is what the block reasoned about.

A useful way to predict the effect of an edit is to find its position and look forward. Only thinking that already exists after the edited spot becomes invalid. Thinking located before the edit is untouched, and whatever Claude thinks from then on is valid as well.

Suppose a conversation has three finished turns, each with one thinking block, and a fourth message is about to be sent.

| Action before turn 4 | Thinking 1 | Thinking 2 | Thinking 3 | New thinking 4 |
| --- | --- | --- | --- | --- |
| Put the update in a new final message | valid | valid | valid | valid |
| Rewrite turn 2's message | valid | invalid | invalid | valid |
| Edit `system` or `tools` | invalid | invalid | invalid | valid |

The bottom row is the most destructive because `system` and `tools` belong to the prefix of every block in the conversation. The middle row spares thinking 1, whose prefix never contained message 2. The top row alters no existing prefix.

Students who know prompt caching will recognize the shape of the rule, since both features care about whether the front of a request stayed the same. The stakes differ. An altered prefix under prompt caching means a cache miss and nothing more. Under the prefix check, the same alteration invalidates the thinking that follows it.